Kenji's team runs everything inside a Google Cloud project and signs in with `gcloud`. He has a working script that checks Anthropic's published list versions against `api.anthropic.com` and must port it to that setup.

For Google Cloud (Anthropic managed), the beta List Eligibility Lists endpoint lives under `claude.googleapis.com`, with the project in the path. Authentication is a bearer token printed by `gcloud auth application-default print-access-token`:

```bash
curl -G https://claude.googleapis.com/v1/projects/$ANTHROPIC_GOOGLE_CLOUD_PROJECT/locations/global/claudeOrganization/invoke/v1/user_profiles/eligibility_lists \
    -H 'anthropic-version: 2026-10-21' \
    -H 'anthropic-beta: platform-efs-attestation-2026-11-05' \
    -H "Authorization: Bearer $(gcloud auth application-default print-access-token)" \
    -d 'policy=policy'
```

The `anthropic-version` and `anthropic-beta` headers carry over unchanged from his old script. He sets `$ANTHROPIC_GOOGLE_CLOUD_PROJECT`, and puts the policy attestation key that names his eligibility list in `policy`. Only platforms that Anthropic has approved for this can make the call.